**Comparing the three visual skills in Document Skills**

Document Skills, a plugin in the Claude plugin marketplace on claude.com, carries the "Verified" developer tier, which marks plugins from developers whose identity Anthropic has verified. Three of its skills deal with visual work: algorithmic-art, canvas-design and brand-guidelines. The table summarizes what the marketplace listing says about each.

| Skill | What it does | Means it uses | What it is meant for |
|---|---|---|---|
| algorithmic-art | Creates algorithmic art | p5.js, with seeded randomness and interactive parameter exploration | Requests such as creating art using code, generative art, algorithmic art or flow fields |
| canvas-design | Creates visual art in .png and .pdf documents | Design philosophy | Requests for a poster, piece of art, design or other static piece |
| brand-guidelines | Gives an artifact Anthropic's look-and-feel | Anthropic's official brand colors and typography | Any sort of artifact that may benefit from that look-and-feel |

The first two skills both produce art, so the distinction between them lies in method and result. The algorithmic-art description centers on code: the art is made with p5.js, and its parameters can be explored interactively. The canvas-design description centers on a static piece, delivered as a .png or .pdf document. Someone asking for a flow field matches the wording of algorithmic-art, and someone asking for a poster matches the wording of canvas-design.

The brand-guidelines skill differs from both because its description concerns styling. It names no single kind of artwork, and the colors and typography that it applies are Anthropic's official ones.